# Design note: latency plan for two agents on the Claude API

**Scope.** We run a lookup agent, whose tasks are a few plain-text calls, and a document agent, whose sessions start with scanned pages and last many turns. The goal is to shorten the wait in both.

**Model of the wait.** Every model call adds a time to first token (TTFT), the delay before a response starts. A five-call answer therefore costs five TTFTs plus the time spent on tools between calls. We can shrink each TTFT, cut the number of calls, or parallelize the calls that must remain.

**Lookup agent: no message thread.** A message thread (beta) holds the conversation on the server so that later calls skip the upload. With so little text to resend, this agent would gain little. Its work goes into fewer calls and parallel calls.

**Document agent: use a thread.** Long or heavy multi-turn conversations are the case that the Claude Cookbook recommends threads for. Its test, published November 2, 2026, ran Haiku 5.5 at low effort with thinking disabled and caching on. For calls after the first, TTFT fell from 0.61s to 0.40s at 4 scanned pages and from 0.82s to 0.48s at 8. At 16 pages (87,297 prompt tokens) it fell from 1.27s to 0.63s, as each request shrank from 22.3 MB to 0.3 KB. Latency shifts with service conditions, so we will measure on our own traffic.

**Document agent: context growth.** Sessions may outgrow the context window and need compaction, where the API summarizes earlier turns in their place. Triggering it at a token threshold makes the crossing request write the summary first, which delays that user's turn, and 50K tokens is the smallest threshold allowed. We will request the summary on demand in the background instead.